For the same-message case of `` `tool_result` blocks must come before other content ``, the Claude Messages API needs only a reordering. This 400 error concerns async tools, where a late result is a `tool_result` block sent after a call's running result. If text or an image precedes that block within one `user` message, the fix is to move the message's `tool_result` blocks ahead of it.

```text
Rejected order in the user message: text, tool_result
Corrected order in the user message: tool_result, text
```